`SetEvent()` registers an event listener on a Zoom Windows Meeting SDK controller, so that the SDK can call the listener's methods when events occur. If the call appears to do nothing, the Zoom plugin's guide (partner-built, in Anthropic's knowledge-work-plugins repository) names one cause: the developer forgot the Windows message loop, which callbacks require. The guide refers readers to its separate Windows Message Loop Guide for the solution.

```cpp
audioCtrl->SetEvent(new AudioEventListener());
```